**Why the environment's key is missing from PHP requests after upgrading**

A PHP application that passes a token in code and also has `ANTHROPIC_API_KEY` exported used to send both to the Claude API. After it moves to the Anthropic PHP SDK release for API version `2026-10-21`, its requests carry just the token. Once code supplies a credential, the SDK stops looking for credentials in the environment and in profiles on disk. The rule covers each credential argument of `Anthropic\Client`, including `authToken`:

```php
$client = new Client(authToken: $token);
```